An MCP server may only ask a user for input in a mode that the client can handle, because the 2026-07-28 Model Context Protocol specification forbids sending requests in unsupported modes. The server learns the supported modes from what the client declares, and a declaring client is required to handle `form`, `url` or both. When the declaration lists no modes at all, it is read as form mode only, which preserves backwards compatibility. In other words, these two values of the `elicitation` capability are equivalent:

```jsonc
"elicitation": {}
"elicitation": { "form": {} }
```